**Q: When inbox-manager in Anthropic's Small Business plugin passes an email to another skill, I assume it just drops off my digest since it's being dealt with. Right?**

No, it stays visible. The inbox-manager skill tells Claude that every handoff, meaning any email passed to another skill in the plugin, gets its own line in the owner's digest. The skill's reasoning is that an item that disappears into another skill without being mentioned reads to the owner as a lost email, and a single such loss "undoes a week of trust." In its worked example for a business called Okonkwo Mechanical, three handoffs all appeared in the digest under "handed off," one line each, so the owner, Ray, knew where they went.